**Reusable pieces extracted by grant-rfp-writer**

The grant-rfp-writer skill in Anthropic's Small Business plugin pulls reusable pieces out of an organization's past applications and proposals. Its list has seven items: organizational background and history boilerplate; program descriptions, by program; staff bios; past performance write-ups, by contract or grant; logic models, theories of change and evaluation plans; budget narratives and standard cost categories; and letters of support, along with who provided them.